**So I leave the AI-assisted header on my demand letter until my supervising attorney has signed off?**

Yes. Output from the `/legal-clinic:draft` skill in Anthropic's claude-for-legal repository says to strip the AI-assisted draft header only after that sign-off. The output warns that filing the draft with a court or agency, or sending it to a client or opposing party, has legal consequences for the client. For that reason a licensed supervising attorney reviews, edits and signs off before the document leaves the clinic. A demand letter headed to an opposing party falls under that warning just as a court filing does, and the output says not to send or file the draft without supervisor approval.